**Q: I'm new to commerce-agents and wiring up my catalog. Each of my colors has its own photo, but they all share a description. Do I have to repeat everything on each one?**

A: You don't. In Anthropic's commerce-agents backend model, the title, description and image describe the family, the record that carries `options` such as size or color. Each variant inherits those fields and may override any of them, so a color can have its own image.

Inside the family's details, each variant appears as a compact row: its id, option values, price, stock, and only the fields that differ from the family. The backends guide shows a row like this:

```text
{"product_id": "V-1", "price": 24.0,
 "in_stock": true, "option_values": {"size": "S"},
 "variant_of": "P-88"}
```

A shared description therefore stays on the family.